REVIEW.md of the Anthropic Terraform provider gives reviewers checks for a pull request that migrates existing Terraform state alongside a breaking change. Two of them concern the migration's coverage and fidelity. There must be an upgrader from every earlier schema `Version`, not only the latest one. Every stored value must also arrive with the same meaning, and none may be dropped or reinterpreted. If either condition is not met or not shown, the change loses its allowed status and is a break like any other.